At a small SaaS company, Amara writes the support prompts but cannot ship them. Each wording tweak sits in the application repository, waiting for an engineer, a build and the next release.

Managed Agents separates the two. A prompt becomes a versioned server-side resource, so it can be evaluated and promoted independently of application code, either through update runs or by changing the version number in config. Four mechanics cover it, using the beta namespace of the Anthropic Python SDK:

- **Create:** `client.beta.agents.create` returns an agent at version 1.
- **Update:** `client.beta.agents.update` adds a new immutable version under the same ID.
- **Pin:** `client.beta.sessions.create` accepts `agent={"type": "agent", "id": AGENT_ID, "version": 1}` to select an exact version.
- **Re-pin:** callers pass a different number to promote or roll back.

Amara's changes still get reviewed, but the approval concerns a version number in config, and the service needs no rebuild.